**Briefing: the two jobs of `commandId` in the Anthropic Sandbox Runtime**

A `commandId` is an opaque string, one per invocation, passed in the fifth argument of `SandboxManager.wrapWithSandbox`.

**Job one: attributing violations.** Seatbelt log lines, seccomp events and proxy denies that occur during a wrapped command are kept under an attribution key, and `getViolationsForCommand(key)` and `annotateStderrWithSandboxFailures(key, stderr)` retrieve them by it. The default key is the wrapped string itself. The project's README recommends an id instead, because only the first 100 characters of a key are compared: long commands that begin alike would cross-attribute, and a repeated command would inherit old events. Lookups need the same non-empty string, and an empty id counts as none.

**Job two: carrying a network allow list.** `registerCommandNetworkLists` adds a list for one invocation on top of the configured one, for the duration of its run. Entries are parsed, matched and validated like `network.allowedDomains`. The call throws for a bad entry or an id under 22 characters, and the id must be unguessable, with at least 128 bits of randomness.

```typescript
import { randomBytes } from 'node:crypto'

const commandId = randomBytes(16).toString('base64url')
const wrapped = await SandboxManager.wrapWithSandbox(
  command,
  undefined,
  undefined,
  undefined,
  { commandId },
)

SandboxManager.registerCommandNetworkLists(commandId, {
  allowedDomains: ['registry.example.org', '*.cdn.example.org:443'],
})
const child = spawn(wrapped, { shell: true })
const unregister = () => SandboxManager.unregisterCommandNetworkLists(commandId)
child.once('exit', unregister)
child.once('error', unregister) // the child never started
```

The example removes the list on `exit` and also on `error`, which covers a child that never started. Registering the same id a second time replaces its list. Unregistering an id that has no list does nothing, and `reset()` clears all registrations.